**I've heard the meeting-briefing skill in Claude's Legal plugin only helps you prepare, and that follow-up afterwards is outside what it does. Is that so?**

No, it covers follow-up as well. The meeting-briefing skill in the Legal plugin prepares structured briefings for meetings with legal relevance, and it also tracks the action items that result from those meetings. The plugin's marketplace listing gives contract negotiations, board meetings and compliance reviews as examples of meetings to prepare for with it. The skill is listed separately from brief, which generates daily summaries, topic research or incident response briefings. Licensed attorneys should review all outputs, the listing says.